**Claude Tag in Slack: large files and channel memory**

Claude Tag received two Slack improvements in Claude Code 2.1.359, released January 5, 2027. Claude became able, usually, to download much bigger files such as long videos, instead of asking the user to share a smaller version. In ongoing threads, Claude began often being told to reread a channel's memory when it changes, sometimes after a delay, which makes it less likely to follow outdated or removed notes.